Bongani maintains a Tier 1 SDK for the Model Context Protocol (MCP). Seeing new beta and stable deadlines, he starts listing every experimental feature and extension as mandatory work, afraid that one slip will cost the SDK its tier.

MCP SEP-3398 (Release Cycle Updates, accepted 2026-10-14) asks for less than he fears. Its milestones make release expectations explicit: Tier 1 SDKs publish betas 1.5 months before release and stable support before the specification is published. They cover the features that the SDK tiering policy requires. Experimental features and extensions stay excluded from mandatory tier coverage.

Tier assignment procedures are preserved as well. A missed milestone is escalated to the Core Maintainers and the SDK Working Group and disclosed in release guidance, but it does not automatically change the SDK's tier or postpone the specification. Bongani can limit his mandatory list to policy-required features.